On a borrowed laptop where he can't install command-line tools, a developer wants to start a pottery studio's glaze-recipe explainer using Claude through AWS. He has been putting the project off, thinking the AWS command-line tool has to be set up first.

Claude in Amazon Bedrock, the Messages API on the `bedrock-mantle` endpoint, does not require it. The AWS CLI, installed and configured, is useful for managing credentials, and it is optional.

The firm prerequisite is an AWS account with Amazon Bedrock model access enabled for the Claude models he intends to use. If the explainer runs on Claude Haiku 4.5, access must be enabled for that model, which is among those open to all Amazon Bedrock customers. Access criteria are set per model, and the Amazon Bedrock model access page in the AWS console shows them for models outside that open group.